**A conversation about putting Claude's Slack behavior under review**

*Two engineers at a Claude Enterprise organization are planning how to manage Claude Tag, whose settings determine how Claude behaves in their Slack.*

**Priya:** Our infrastructure changes get a reviewed plan. Can Claude's Slack settings get one as well?

**Marc:** Yes. Anthropic's Terraform provider has resources whose names start with `anthropic_beta_claude_tag_`. They call the Claude Tag API for us, so a change to Claude in Slack goes through the review we use for infrastructure.

**Priya:** The name includes "beta".

**Marc:** The API is in beta, and its header is `experimental-claude-tag-2026-10-21`. Only Claude Enterprise organizations have access, which covers us.

**Priya:** Would you recommend Terraform to everyone?

**Marc:** I'd recommend it to people like us, who keep other configuration in Terraform and want to see the plan before the settings change. Someone operating a pipeline of their own is better served by syncing settings from version control with the API.

**Priya:** Suppose I only care about one channel's instructions. Can the resource contain just those?

**Marc:** Be careful there. A resource states the complete settings of its channel or workspace, so Terraform clears what you don't write. The channel's reply mode is exempt, but nothing else is.

**Priya:** And what does Claude use after a setting is cleared?

**Marc:** An inherited value. In a channel, that can be the workspace's value. If you drop `enabled` from a channel that is already set up, the inherited value decides, and Claude may switch on or off. Whatever that first apply clears can't be restored.